**I'm a regular member of a Slack channel that has Claude in it. Do I need the admin page?**

*No special role, I just tag Claude now and then and would like to shape how it works with us.*

You don't. Ordinary channel members work with Claude Tag, the Claude that answers in your team's Slack channels, from inside the channel itself. You have three things to work with there: memory, routines (standing work that runs on its own, such as a Monday-morning report), and the channel's `Configure` page, reached from the `Configure` link in Slack.

An administrator can restrict the last one. When `Channel member edits` is set to `Block` on your workspace's page or the Slack page, the `Configure` page is read-only for members.